Not every team can pull measured usage and cost reports for its Claude traffic. The credential may be missing, or the requests may go through a cloud platform outside the reports' coverage; Amazon Bedrock, Vertex AI and Microsoft Foundry traffic should not be assumed to appear in them. A cost profile is still possible. In place of the Usage and Cost Analytics API, the fallback is to read the code that builds the requests and estimate from what it sends.